Where do the task description and grading rubric go when a Claude Managed Agents (beta) session should work toward a graded goal? They are not settings of the session, and putting `description`, `rubric` or `outcome` directly on `sessions.create()` is a mistake. The goal, called an outcome, travels as an event in every case, whether sent to an existing session or seeded through `initial_events`. Its type is `user.define_outcome`.